On the Claude API, Anthropic SDK tracing with OpenTelemetry carries the status Available for two APIs. The first is the Messages API, and the second is Managed Agents. Each entry covers all models. In practice, the SDK can emit a span for a Messages API request and also for requests your code sends to Managed Agents, such as events sent to a session, and your application's exporter forwards the spans to your observability platform.